**Q: Several AI laws apply to our system. How does the aia-generation default template lay them out?**

Each gets its own subsection. Section 6, Regulatory classification, of the default AI impact assessment template in the aia-generation skill (ai-governance-legal plugin, anthropics/claude-for-legal) calls for one subsection per regime in the regulatory footprint that applies to the system. The footprint is the list of regimes recorded in the plugin's CLAUDE.md configuration.

Within each subsection, the template names the regime and asks for the system's tier with a pinpoint citation to the controlling provision. It then lists prohibited practices triggered (none identified, or the specific provision and why), the applicable obligations with citations, the effective or enforcement dates, and any ambiguity or open interpretation that is not yet settled.